To price a fan-wiki answering service on Claude Haiku 5.5, a developer counts only the fresh tokens when choosing a price tier. Each call reuses 75,000 tokens of lore and adds 40,000 tokens of new episode text, which looks comfortably small.

The call is really 115,000 tokens long. On a model priced by prompt length, prompt cache reads and cache writes both count toward that length. Claude Haiku 5.5 has one set of prices for prompts up to 100,000 tokens and another above it, so here cache reads cost $0.05 rather than $0.01 per million tokens, and 5-minute writes cost $0.625 rather than $0.125.

More generally, the caching multipliers (1.25x for 5-minute writes, 2x for 1-hour writes, and a read rate that differs by model) stack with other pricing modifiers, including the Batch API discount, long context pricing and data residency.